**The heading-only print loop in the sales-proposal recipe (Python)**

This short Python loop from the Claude Cookbook's multiagent sales-proposal example displays the section structure of a Markdown proposal written by a Claude Managed Agents (beta) coordinator agent. It splits the text into lines and prints those that begin with `#`.

```python
for line in proposal.splitlines():
    if line.startswith("#"):
        print(line)
```

The variable `proposal` is a string holding the `content` input of the coordinator's `write` tool call, taken from the `agent.tool_use` event in the session log. To read the entire document, print `proposal` itself.